**Q: With v2 of the MCP TypeScript SDK, I assume I call `createServer()` at startup and then add my tools to the object it gives back. Correct?**

No, on both counts. In `@modelcontextprotocol/server`, `createServer()` is a factory: a function you write that builds a fresh `McpServer` and registers every tool, resource and prompt on it. Anthropic's mcp-builder skill guide says registration belongs inside that function, never on a shared instance outside it. You also never call the factory yourself. You hand it to a transport entry point such as `serveStdio` or `createMcpHandler`, and the entry point calls it.

```typescript
import { McpServer } from "@modelcontextprotocol/server";
import { serveStdio } from "@modelcontextprotocol/server/stdio";

function createServer(): McpServer {
  const server = new McpServer({ name: "example-mcp-server", version: "1.0.0" });
  // register every tool, resource and prompt here
  return server;
}

serveStdio(createServer);
```